**Grouping an answer's references by the document they came from**

A research app wants a "Sources" panel that lists Claude's citations under each document. The request to the Claude API held a plain text file, a PDF and a custom content document (a list of developer-supplied text blocks). Citations to the first use character positions, those to the second use page numbers, and those to the third use block positions. All three kinds still report which document they quote, numbered 0, 1 and 2 in this case. The panel groups on `document_index` and labels each group with `document_title`.